**Building a status badge for our admin panel. How many states can a customer's Enterprise Frontier Safeguards status be in?**

Three: `pending`, `active`, and `rejected`. The value is the `status` field inside `programs.efs`, the object on a customer's user profile that reports their standing in Enterprise Frontier Safeguards (EFS). Your platform gets it by retrieving the profile with `GET /v1/user_profiles/{id}`, since listing profiles returns `programs.efs` as `null`.

A Python mapping from those values to badge text could look like this:

```python
BADGES = {
    "pending": "Pending",
    "active": "Active",
    "rejected": "Rejected",
}
```

Keep `inactive` out of this mapping. That value belongs to the individual entries under `programs.efs.features`, which are each `active` or `inactive`.